An API key shared with other workloads can stop a team from confirming Claude API savings, because the usage and cost reports prove a saving only where traffic is attributable. That confirmation is read after production has switched, not before. Earlier steps rely on other evidence: eval results decide locally which changes stay, and the winner gets a shadow-run on live traffic ahead of the switch. The switch itself is the cutover, and the eval continues to run past it.